Controlling costs and showing return on investment (ROI) for Claude Code is the subject of the on-demand webinar "How to control costs and show ROI for Claude Code on Google Cloud". Shipping code more quickly is the subject of another on-demand webinar, "Ship Code Faster with Claude Code on Vertex AI". Both Claude Code sessions are part of "Build faster with Claude on Google Cloud", the developer webinar series from Anthropic and Google Cloud.